Sign-in to a Claude directory connector can fail because of mismatched client IDs. If the OAuth client from the user's organization, or the one from Anthropic, has a different ID than the listing's client, Claude doesn't try the next candidate. The candidates for a new connection are ranked, and the first one found is used. An organization admin's client for the MCP server's URL (entered, for instance, while adding it as a custom connector) ranks highest. The developer's portal entry is second, and a client Anthropic set up for the URL is last. This order applies to listings where Anthropic holds the client secret.